A wedding-video studio prices an agent that assembles shot lists over long working sessions. Its developer copied the formula from an earlier chatbot, tokens multiplied by rate, and plans to run the agent through Claude Platform on AWS.

The agent is built on Claude Managed Agents, which is billed on two dimensions: tokens and session runtime. The copied formula misses the second one. Tokens are billed at the model's rates, and runtime costs $0.08 USD per session-hour while the session's status is `running`.

On Claude Platform on AWS, both the token and the runtime charges convert to Claude Consumption Units at the standard rate, so that is the unit to plan in. Claude Models on Google Cloud (Anthropic managed) bills usage in Claude Consumption Units as well. Amazon Bedrock is different: AWS bills the usage there, and these rates don't apply.